A backend developer named Tomasz keeps running into three kinds of trouble in his sessions with Claude: risky shell commands, leftover debugging lines in files headed to production, and passwords typed straight into source files. For some of these he only wants a heads-up. For others he wants the action stopped.

The Hookify plugin from the Claude marketplace supports both responses. A Hookify rule can either warn about an unwanted behavior or block it. The plugin's listing names exactly these cases as examples: dangerous bash commands, debug code in production files, and hardcoded credentials. Tomasz can therefore decide rule by rule. He might set a warning for debug code and a block for hardcoded credentials. Each rule is defined in a markdown file, without writing code.